Residents use a city's recycling chatbot for two very different things: quick questions about which bin takes pizza boxes, and tangled ones about bulk pickup for a whole apartment building. The developer, who runs the bot on Claude Fable 5.2, goes looking for a switch that turns reasoning off for the easy questions.

No such switch exists for this model. On Claude Fable 5.2 and Claude Mythos 5.2, adaptive thinking is always on. The control that Claude Platform offers instead is the effort parameter, which governs how deep the thinking goes.

So the developer changes the question from "on or off" to "how much." He picks a lower effort for the simple bin lookups and a higher effort for the multi-step pickup problems, and thinking stays enabled in both cases.